Intent-signaling system prompt text asks Claude Fable 5.2 for an opening line, brief updates and a closing recap:

```text
Before you start, say in a line what you're about to do; brief updates while you work help the user follow along. Close with a short recap that stands on its own (what you found, what you did, and what's next), so a reader who only sees the last message has the full picture.
```

On Anthropic's coding tasks, every run then had a message before the first tool call, and output tokens per task rose roughly 20 percent. It fits human-in-the-loop use, and pairing it with a harness-appended progress reminder increases interactive updates.